**Q: We set Channel member edits to Block in Claude Tag. That freezes the channel instructions for our channel managers too, doesn't it?**

No. A channel manager can edit channel instructions even when the scope's Channel member edits setting is **Block**. Channel managers, available on the Enterprise plan, are members of your Claude organization named to set up Claude in a specific Slack channel without the Owner role, and editing that channel's instructions is part of the role.

If you don't want a particular person editing instructions as a manager, remove them through **Add managers** on the channel's page. You can also review their activity: your organization's audit log, read through the Compliance API, records that a channel manager saved channel instructions from the Configure page, though not the values entered.